**Before I pitch central connector provisioning in Claude to IT, which apps does it cover? Is the list closed to other vendors?**

Enterprise-managed auth, which lets Team and Enterprise admins authorize a connector once for the whole organization, currently provisions these connectors: Amplitude, Asana, Atlassian, Canva, Crossbeam, Datadog, Figma, Granola, Linear, Lovable, Monday.com, Notion, Slack, Supabase and Unblocked. The list is open, since any MCP (Model Context Protocol) provider can add support for Enterprise-managed auth. Claude-issued auth, the beta identity source that needs no identity provider, has its own list and works only where the connector's provider supports it.